The HubSpot scoring reference of the lead-triage skill, in Anthropic's Small Business plugin, carries a warning about flat scores. A CRM with no logged engagement scores every lead the same; the reference's example is ten leads with ten identical composite scores of 0. Sorting identical scores produces an arbitrary order. According to the reference, presenting that order to the owner as a priority list "is worse than saying nothing."